Every Monday, a bakery chain's analyst, Joel, wants Claude to tell him which stores sold the most sourdough. His script converts a huge sales spreadsheet to text and drops all of its rows into a Claude API prompt, so the model has to read the entire table before answering.

For tabular data, the code execution tool offers a leaner route. Joel mounts the data as a CSV into the code execution tool, and the model queries it in a sandbox. Only the code and its output reach the context, so the rows themselves are not sent as prompt tokens.

This is one way of making access to large context efficient. Like other methods of sending fewer tokens, it can add an extra call or more tokens downstream, so Joel should let an eval decide between the two input shapes.